"Claude saved me a lot of time this sprint" gives a teammate nothing to try, and neither does "I migrated the payments service with Claude". Both report something already complete. A note that plan mode in Claude Code (Shift+Tab) shows which files will be touched before any edit is different, because a reader can use it the next day and pass it on, so its value builds across the team. Preferring reusable techniques to status updates is the advice the Claude Code champion kit gives engineers on what is worth sharing.